An online language-tutoring marketplace wants one number per week: the subject with the most booked hours. Today its assistant pulls every lesson record for every subject into the conversation, so Claude reads thousands of rows to produce a one-line answer, and token use climbs with bookings.

Programmatic tool calling on the Claude API moves that work out of the model's context window. Claude Opus 5.6 writes code that calls the lookup tool inside a code execution container, totals the large result sets there, and prints the conclusion. Only that aggregated output returns to Claude, not the raw rows, which is where the token saving comes from.

The request needs the code execution tool, version `code_execution_20260120` or later, plus `"allowed_callers": ["code_execution_20260120"]` on the lookup tool. Stating in the tool's description that it returns JSON helps, because Claude then attempts to deserialize and process the result in code.